**Does a Claude plugin go live in Anthropic's directory the moment someone submits it?**

No. Anthropic checks a submitted plugin before it's listed in the directory. The checking continues after the first listing, because every version of a listed plugin gets automated validation and a security scan. This matters because some parts of a plugin run code: agents and hooks can run commands on your computer when Claude Code runs there, and a local connector runs a program on a machine. The checks apply only to directory listings. A plugin you add from a marketplace URL or upload yourself isn't covered, so add those only from sources you trust.